**A 200 doesn't guarantee a finished Claude API stream**

With streaming over server-sent events (SSE), the Claude API can send status 200 and fail afterward. Checking the HTTP status won't reveal such a failure, which falls outside the usual error mechanisms and shows up as an error event within the stream. Although the SDK retries a failed request up to two times by default, it makes no retry for errors inside a stream, so your code has to catch them.